**Claude Platform OAuth as a Beta Service**

Claude Platform OAuth, which includes linked billing, has the status of a Beta Service. That means it is prerelease software, provided under the developer's agreement with Anthropic (the Commercial Terms of Service are one such agreement) and under the Service Specific Terms. While the beta lasts, its endpoints, parameters and behavior can change. It might not be suitable for production use.